The streaming Messages API is the option to consider for longer-running Claude API requests, and a large `max_tokens` value shouldn't be set without it. The reason lies in the network: some networks might drop a connection that has been idle for a certain period. A non-streaming request caught this way can fail or time out with no response from Anthropic. In the Anthropic TypeScript SDK, streaming looks like this:

```typescript
const client = new Anthropic();

const stream = client.messages.stream({
  max_tokens: 30000,
  messages: [{ role: "user", content: "Draft a detailed tutorial" }],
  model: "claude-opus-5-6"
});
const message = await stream.finalMessage();
```